**Review of a Claude Desktop configuration change for skills and plugins**

The change adds this block to the JSON managed configuration:

```json
{
  "workspace": {
    "skillScanningAllowedFingerprints": ["<string>"],
    "projectMessagingEnabled": true,
    "allowManagedHooksOnly": true
  }
}
```

**Comment 1: the shape is right.** Claude Desktop v20.24353.0 (2027-01-05) added all three keys under `workspace`. The two booleans allow projects to message each other and allow managed hooks only. Each string in the array allows a skill or plugin that failed the security scan, so please say in the description which item each one covers.

**Comment 2: scanning affects memories.** We run `skillScanningEnabled` as `true`. Release v20.12914.0 (2026-12-31) stopped Claude in the Claude tab from saving a memory when the security check of its text couldn't be completed. While a new skill version is scanned, the previous version stays in use.

**Comment 3: the pin is incomplete.** The description says that turning off Sync automatically freezes every plugin in our `allowedPluginMarketplaces` source. That Setup switch, added in v20.24353.0 for `github` and `git` sources, kept users on the marketplace's current commit and stored the branch or tag in `syncRef` for later updates. Only Setup reads `syncRef`. Plugins that come from other repositories stay on a version only with a `sha`.

**Comment 4: marketplaces that users add.** In v20.12914.0, most plugins from marketplaces added in the Claude tab began to run in Code sessions on the computer too, unless `userPluginMarketplacesEnabled` is `false` or Claude Code's managed settings list allowed or blocked marketplaces. Setting `disableAutoUpdates` to `true` kept "Sync automatically" off for them, and `disableNonessentialTelemetry` did the same.